**Q: Fetched pages eat my context window. How does Claude's "dynamic filtering" help, and what setup does it take?**

Dynamic filtering is part of the Claude API's web search and web fetch tools. Claude filters the results inside the code execution environment, a sandboxed container, before they reach the context window.

There is no sandbox setup for you to do. When dynamic filtering runs, the API automatically provisions the code execution it needs for that request, so you don't add the code execution tool for this purpose.

Versions do matter, though. The current web tools (`web_search_20260209`, `web_fetch_20260209` and later) require `code_execution_20260120` or later as their code execution version, which rules out pairing them with `code_execution_20250825`.